**The `type` field in a Delete project document response**

`type` is one of the fields returned by Delete project document, the endpoint in the Claude API's Compliance API that permanently hard-deletes a project document. Its value is a constant string, so it is the same no matter which document was removed:

```json
"type": "claude_project_document_deleted"
```

The field's purpose is to confirm the deletion. To learn which document was removed, code reads the separate `claude_project_document_id` field.